**Does a `search_result` block take cache settings, or is that only for other content types?**

It does. On the Claude API, a `search_result` block, used to give Claude your own content with a source and title for citation, has two optional fields: `citations` and `cache_control`. The `cache_control` field is an object holding cache control settings, for example `{"type": "ephemeral"}`. It goes at the top level of the block, beside the required fields:

```json
{
  "type": "search_result",
  "source": "https://example.com/article",
  "title": "Article Title",
  "content": [{"type": "text", "text": "The actual content of the search result..."}],
  "citations": {"enabled": true},
  "cache_control": {"type": "ephemeral"}
}
```

A block without it is still valid.